**Q: First day with Claude Code, and it says Claude Max, Ultra, or Pro is required to connect. My company has a Team plan that should cover me. Do I need to buy my own subscription?**

The error points to a login mix-up. When a member of a Team or Enterprise plan sees the message that Claude Max, Ultra, or Pro is required, it means the wrong login method was selected on the Claude Code setup screen.

Run the login command again inside Claude Code:

```
/login
```

This time, select the account associated with your primary work email address. If you still can't connect afterward, the Claude Help Center article "Having trouble using your Team or Enterprise account to access Claude Code?" is the next place to look.